`gatewayInternalNetworks` is a Claude Code managed setting for organizations whose internal network uses public IPv4 space that they own. Listing such a block in the setting lets Claude Code accept a Claude apps gateway on that public space. Both the gateway and the user's machine must be inside the listed block. When no single block contains both, the setting doesn't apply, and the gateway should get a private address instead.